**How many people still approve each step by hand?**

Before planning a training session, Beatriz, who manages workplace tools at a nonprofit, surveyed staff on whether they click through Cowork's approvals or let tasks run. Half never replied.

Cowork's OpenTelemetry monitoring (Team and Enterprise plans) records this on the `tool_decision` event, which is logged when a tool permission decision is made. Its `permission_mode` attribute is the permission mode that was active when the call's permission check began. Values include:

- `"default"` for **Manually approve**
- `"auto"` for **Automatically approve**, Cowork's label for Auto mode
- `"bypassPermissions"` for **Skip all approvals**

Beatriz counts events by `permission_mode`, leaving room for other values because these three are examples. Claude Desktop 3.1623.0 and later send the attribute, so she checks app versions before trusting the totals.